Tenants of a property-management firm report leaks and broken heaters through a chat agent. Until now, the developer has copied each report into the firm's work-order system with custom scripts, one script per outside service. The work-order vendor offers a Model Context Protocol (MCP) server, and the developer wonders whether the agent can use it directly.

It can, through the MCP connector in Claude Managed Agents (beta, header `managed-agents-2026-04-01`). The connector attaches MCP servers to an agent so that it can reach external tools, data sources and services over one standardized protocol. The developer lists the vendor's server by name and URL in `mcp_servers` when creating the agent, adds a matching `mcp_toolset` entry to `tools`, and supplies credentials from a vault when a session starts. Amazon Bedrock works differently: AgentCore Gateways take the place of server URLs there.